A network engineer at a manufacturing plant is asked what an automated defense system could actually do when it spots suspicious traffic or behavior. He needs a concrete list for a planning meeting.

Anthropic's Zero Trust for AI agents guide describes Agentic SOAR, an adaptive generation of Security Orchestration, Automation, and Response platforms, and names the response actions it could take. One is automated quarantine or isolation at the network or system level. Another is dynamic access control adjustment at the user or resource level. The remaining two are session termination and credential revocation.

The guide adds that all of these are executed through identity-based isolation and short-lived-credential infrastructure, which it builds in its Part III. The engineer's plan therefore covers that infrastructure as well as the response actions that run on it.